**The agent ID returned by `client.beta.agents.create`**

`client.beta.agents.create` in the Ruby SDK returns a Claude Managed Agents agent that persists after the call. Its ID is the value to store, because every later `client.beta.sessions.create` call refers to the agent through it. The create call is made once. It must stay out of the request path, and in production its place is in setup.

```ruby
# Setup, run once; store agent.id
agent = client.beta.agents.create(
  name: "Coding Assistant",
  model: :"claude-opus-5-6",
  system_: "You are a helpful coding assistant."
)
```